**I'm parsing Claude's stream events by hand. Which one tells me what context editing cleared?**

The final `message_delta` event. Context editing is the beta Claude API feature (header `context-management-2025-06-27`) that clears old tool results or thinking blocks before the prompt reaches Claude. A non-streaming response reports the applied edits in its `context_management` field, and a streaming response places that field in the last `message_delta`, next to `delta` and `usage`:

```json
{
  "type": "message_delta",
  "delta": {"stop_reason": "end_turn", "stop_sequence": null},
  "usage": {"output_tokens": 1024},
  "context_management": {
    "applied_edits": [
      // ...
    ]
  }
}
```

Have your parser read `context_management.applied_edits` from that event to see which edits were applied.